On Anthropic-hosted deployments of Claude in Microsoft Foundry, `anthropic-user-profile-id` is usable only after the organization link exists. That link connects the organization holding your Foundry resource with the one that creates your user profiles. From then on, the header carries the ID that attributes a request to an end customer:

```
anthropic-user-profile-id: uprof_011CZkZCu8hGbp5mYRQgUmz9
```

Before the link is in place, sending the ID of a profile from your Claude API organization gets a `400`.